The Seismic MCP Connector for Claude, listed as the Seismic plugin in the Claude marketplace, provides two things according to its listing: secure authentication and scoped access to Seismic. The listing says that these enable Claude to "generate accurate, context-aware responses grounded in approved content and tools." Both the description of the access and the description of the resulting responses are the listing's own claims.